**`ElicitationResult` hooks run on declines and cancels too**

Claude Code's `ElicitationResult` event fires for every kind of user response to an MCP server's request for input, including a decline or a cancel. Whatever `action` the hook returns replaces the one the user chose. For that reason a hook has to confirm that the input's `action` is `accept` before it returns `accept`. Without the check, a declined request becomes an accepted one. With the hook's stdin stored in `input`:

```bash
if [ "$(jq -r '.action' <<<"$input")" = "accept" ]; then
```